With one free hour to gather files, Camille, a 2L, has to decide which documents deserve the search. She is about to set up the law-student plugin from Anthropic's claude-for-legal repository.

The plugin's setup skill, `/law-student:cold-start-interview`, singles out three kinds. Among exam prep materials, it rates old exams from the same professor as "highest signal"; the exam-forecast skill draws professor patterns from past exams. Graded essays that carry professor feedback it calls "gold" for the writing and IRAC-practice skills, which learn her writing voice and feedback patterns from them. Past outlines count whatever their subject, because the format transfers.

Camille can therefore start with her current professors' old exams and her marked-up essays. Her 1L Contracts outline is worth sharing too, even though she no longer takes that class.